**Q: I want Claude Tag to query our OpenSearch domain through the federated AWS role. I figured adding the endpoint to Allowed hosts would be enough, but it still fails.**

Adding the host won't fix this one. Agent Proxy, which signs Claude's AWS requests with the role's credentials, reads the service and signing region from the hostname and needs the region as the last label before `amazonaws.com`, as in `service.region.amazonaws.com`. An OpenSearch domain endpoint exists only with the region before the service name, so there's no such form to switch to. A host like that can't be reached through a Claude Tag federated connection. Contact Anthropic with the hostname.